# Exercise: predict what the program sends back

This exercise uses Anthropic's Python example of async tools on the Claude Messages API (`claude-opus-5-6`). It has a slow background tool `run_tests`, a quick tool `list_packages`, and the `wait` tool. A late result is the final output of a background call. After starting any new calls, the program picks the text for wait calls:

```python
if late_results:
    wait_answer = "A result arrived."
elif running:
    wait_answer = f"No news. The wait ended after {held_seconds} seconds."
else:
    wait_answer = "No call is running."
```

**Questions**

1. Nothing is running. The response calls `wait` first and `run_tests` second. What does `wait` receive?
2. Tests are running. The response calls only `list_packages`. Does the answer wait for the tests?
3. Nothing is running. The response calls only `wait`. How long is the pause?
4. Which `status` does the wait answer carry?

**Answers**

1. "No news. The wait ended after 0 seconds." The first pass over the calls skips `wait` (`case "wait": pass`), so `run_tests` starts and gets its running result before any wait answer is chosen. By then `running` contains the new call, whatever the order of the blocks. No hold takes place, because a second tool is present and a hold would postpone its first result.
2. No. `list_packages` receives its final result, "api, web", right away. Background work doesn't block other tools.
3. There is none. A `wait` call is left unanswered only when it is alone in the response and a call is running. Here the reply is "No call is running."
4. None. The answer is an ordinary `tool_result` with `type`, `tool_use_id` and `content`.